**Is the sample `clid_…` value a shared test ID I can use?**

*The Python sample for Sign in with Claude already has a client ID filled in. I'd like to skip registration and try the flow with that one first.*

That value, `clid_01ABcDeFgHiJkLmNoPqRsTuV`, is an example. Your integration needs its own, and getting it is the first task: set up a sign-in app, which gives you a client ID. After you register the OAuth app, copy the ID from platform.claude.com into your code:

```python
# Copy from platform.claude.com after you register your OAuth app.
CLIENT_ID = "clid_01ABcDeFgHiJkLmNoPqRsTuV"
```

Your back end sends this value as the `client_id` parameter when it redirects a user to sign in. Sign in with Claude is in beta, so endpoints, parameters, and behavior can change.